**I'm wiring a Claude Code cloud scheduled task to GitHub. Does "Pull request" only mean a new PR? And what counts for releases and issues?**

No, the Pull request category is wider than new PRs. For GitHub triggers on Claude Code cloud scheduled tasks (formerly routines, in research preview), the three categories fire as follows:

- **Pull request**: a PR is opened, closed, assigned, labeled, synchronized, or otherwise updated.
- **Release**: a release is created, published, edited, or deleted.
- **Issue**: an issue is opened, edited, closed, reopened, labeled, assigned, or otherwise updated.

You can subscribe to a whole category or to a single action in it. Some pull request events are still skipped: PRs from forks, drafts by default, and, on public repositories, events where the author or the person causing the event lacks write access.